"Why is this file back?" asks a developer at a ski resort, whose lift-status agent had just removed a note about a closed trail. The note reappeared with slightly different text.

The agent runs in a Claude Managed Agents self-hosted sandbox (beta), and its notes are a memory store attached with `access: "read_write"`. A second session had updated that memory in the store since the previous sync. A deletion counts as a change, so this is a conflict: changed in the store, deleted in the sandbox. At the next sync the worker, the process that keeps local files and the store aligned, writes the store's version back to the sandbox.

The new text comes from the second session, and the agent's deletion is lost even though the tool call succeeded. The agent gets no notice, and only a warning in the worker's log records the loss.